An app that turns plumbers' voice notes into job reports marks every failed Claude call as permanently lost. One morning dozens of reports land in that pile, all with the same error code, at a time when the company's key-storage service was unreachable.

Those failures were retryable. The app calls the Messages API from a Claude Platform workspace with a customer-managed key (CMEK), a key in the company's own key management service that Anthropic uses to encrypt data (available through Enterprise Frontier Safeguards, in beta, or Enterprise Data Controls). If that service can't be reached, requests can succeed for up to an hour and then fail. On the Messages API they return a 503 error with the code `cmek_key_unreachable`, and they can be retried.

The developer should route that code to a retry queue and restore access to the key management service so that the retries can go through.